**Why a research project needs a stated optimization function**

Anthropic's GitHub repository anthropics/knowledge-work-plugins contains a bio-research plugin for life science researchers. The plugin's scientific-problem-selection skill includes a reference file, `03-optimization-function.md`, titled "SKILL 3: Optimization Function Selection." It helps scientists articulate how their project should be evaluated and define what success means. Skill 2 of the same set deals with likelihood of success, which it treats as the X-axis. Skill 3 deals with the Y-axis, which is the impact a project has if it succeeds.

The core principle is "Pick the right optimization function." In this usage, an optimization function is the set of metrics against which a project is judged, and the principle holds that different types of projects should be evaluated by different metrics. The skill's key insight is that "value is in the eye of a belief system." For that reason, it says that the value creation framework must be stated explicitly and led with.

The skill ties a familiar kind of disagreement to this point. It claims that conflict between trainees and PIs (principal investigators), or between authors and referees, commonly comes from a misunderstanding about which category a project falls under. The root cause, it says, is often a failure to articulate the evaluation criteria clearly.

Under the heading "The Fundamental Truth," the skill lists three defaults. The default state of every new discovery is irrelevance, the default state of every new technology is non-use, and the default state of every company is death. According to the skill, scientists must actively work against these defaults in two ways: by choosing the right metrics and by scoring well on at least one axis.